# A conversation about held-out cases

Two engineers were running hill-climbing rounds in Claude Code on a Claude-powered classifier. Their eval was split into train cases, which may be studied, and test cases, which are scored but held out.

**Priya:** Test dropped this round. I want to open two of those transcripts and see why.

**Tomas:** Each round is analyze, apply, run, record, and two rules hold throughout. Only train transcripts get read, and neither the eval set nor the budget changes without the user's approval.

**Priya:** Then the main session can read some train failures itself.

**Tomas:** The outer session reads no transcripts. For choosing changes it sees scores only. The analyzer subagent proposes changes and sees nothing but train data, so nothing from the test set can leak into a proposal. That separation is the data-isolation guarantee.

**Priya:** I'll reuse last round's analyzer and point it at `v3/traces/`.

**Tomas:** Both parts need fixing. Spawn a fresh one with the Task tool, one per round, which also keeps transcript content out of the outer session's context. And the runner writes a trace for every case, so that directory contains test traces too. List the exact `vN/traces/<id>_rep<k>.json` paths whose `<id>` appears in `_state.json.train_ids`, or copy them to a scratch directory, and tell it to read nothing else under `traces/`.

**Priya:** Is an analyzer needed every time?

**Tomas:** No. When the user has named a fix, or the last result points straight at one, we write `vN/change.md` ourselves. Today nothing is that clear, so we spawn one.